# One migration, three commands: a walkthrough of Claude Code from plan to follow-up

A developer has a complex migration to carry out and wants to settle the approach before Claude works autonomously. She begins in her terminal:

```bash
claude --permission-mode plan
```

This starts Claude Code in plan mode, where Claude explores by reading files and running commands and proposes a plan ahead of the work. She refines the plan with Claude, saves it as `docs/migration-plan.md`, commits it, and pushes so that the cloud VM can clone it.

Her second command hands over the execution:

```bash
claude --cloud "Execute the migration plan in docs/migration-plan.md"
```

Given a task description, `--cloud` creates a new cloud session on claude.ai for the current repository. A cloud session is a Claude Code session that runs on cloud infrastructure, and the flag requires a claude.ai account.

Later she opens the session in the Claude mobile app; claude.ai would serve equally well for checking progress or interacting directly. Claude asked a question while she was away, and the session has been idle since. She can still reply, because answers are accepted up to environment expiry, and the session continues from what she writes.

Back at her desk, she wants to add an instruction to the same session. Running `claude --cloud` with another task description would create a second session, so she adds `-p` and passes the session ID:

```bash
claude -p "Run the test suite after the migration" --cloud <session-id>
```

In this form, `--cloud` queues the message into the existing session. The session's claude.ai/code URL is accepted in place of the ID.